**When 1,000 agents is too many for one run**

By default, an agent-written script running as a dynamic workflow run (beta) on a self-hosted Claude Managed Agents server can start 1,000 agents and continue for about a day. If runs of that size would spend more than you want, reduce the number of agents a run may start. The value to lower is `workflows.max_agents_per_run` in the settings file. After editing it, apply the change. The lower number governs each new run.